Once a prior authorization request has been assessed, the decision has to be written up: an authorization number for an approval, a rationale for a denial, or a specific list of requested documents when the case is pended. A notification letter for the provider, a complete audit trail and a final decision package accompany it. In the Prior Authorization Review Skill, a Claude Code skill from Anthropic's anthropics/healthcare GitHub repository, all of this work belongs to Subskill 2, titled "Decision & Notification."